The team behind a debate-prep app already gets quotes by prompting: "support every point with a direct quotation from the brief." A developer proposes replacing that instruction and is asked what the app would gain.

The citations feature of the Claude API, enabled with `citations.enabled=true` on each document, has three advantages over prompting Claude to cite sources:

1. **Cost.** The quoted passage arrives in a field named `cited_text`, which does not count toward output tokens. A prompt that asked for direct quotes might therefore get cheaper, although enabling citations slightly increases input tokens.
2. **Reliability.** The API parses the citations and extracts `cited_text` directly, so they are guaranteed to contain valid pointers to the provided documents.
3. **Quality.** In Anthropic's evaluations, the feature is significantly more likely to cite the most relevant quotes than purely prompt-based approaches.